**Q: My Claude Code mod was built in the terminal. How will its button hotkeys look in the Desktop app and in VS Code?**

The Desktop app shows a `Button`'s hotkey as a small key beside the label. If the button has children, the small key sits beside the children instead. This holds for both styles, the default bracketed button and one with `plain: true`. That differs from the terminal, where a bracketed button draws as `[ Add one ]` with no hotkey shown.

The VS Code extension shows just the label for either style, and the hotkey does nothing there. Those users click the button or press Enter on it.